`autoMode.environment` is the name of a set of entries used by auto mode in Claude Code. The entries tell the auto mode classifier which repos, buckets, and domains the user trusts. They can be written by hand, or drafted by the guided setup command `/auto-mode-setup`, which reads the project and the user's recent sessions in it.